The complete example script in the parsing-techniques reference of Anthropic's plugin-settings skill (plugin-dev toolkit for Claude Code) opens with a shebang, strict shell options and a variable holding the settings path:

```bash
#!/bin/bash
set -euo pipefail

# Configuration
SETTINGS_FILE=".claude/my-plugin.local.md"
```

The path shown is a sample. After these lines the script either applies defaults or parses the file, validates the values, exits if the plugin is disabled, and finally acts on the settings.